# Self-Check: From Similarity Scores to a Prompt for Claude

These questions cover the end of a retrieval-augmented generation (RAG) pipeline built on the Claude API, where stored text chunks are scored against a user's query and the best one is placed in a prompt. The figures come from Claude Academy's "Building with the Claude API" course, whose imaginary embedding model gives each text two numbers, a medical score followed by a software engineering score.

**A query about the software engineering department normalizes to [0.112, 0.993]. Which chunk is retrieved?**
The software engineering chunk. Its cosine similarity with the query is 0.983, while the medical research chunk reaches only 0.398.

**What scale are those scores on?**
Cosine similarity spans -1 to 1. A value near 1 signals high similarity, a value near -1 signals very different vectors, and 0 means the vectors are perpendicular, with no relationship between them.

**How would the same results look as cosine distance?**
Cosine distance is 1 minus cosine similarity, and it appears often in vector database documentation. The software chunk's distance is 1 - 0.983 = 0.017 and the medical chunk's is 1 - 0.398 = 0.602. The smaller number now marks the better match, since similarity falls as distance grows.

**What might a final prompt containing the software chunk look like?**
An instruction comes first, followed by the question and the chunk, each wrapped in its own tags:

```
Answer the user's question about the financial document.

<user_question>
How many bugs did engineers fix this year?
</user_question>

<report>
## Section 2: Software Engineering
This division dedicated significant effort to studying various infection vectors in our distributed systems
</report>
```